**`model.display_name` in Claude Code status line scripts**

`model.display_name` is the field that gives a status line script the name of the current model. Claude Code sends it within the JSON session data on stdin, and the status line, a customizable bar at the bottom of Claude Code, shows what the script prints. Both the cost-tracking example and the multi-line example read this field and print it inside square brackets. In Bash, using `jq`:

```bash
input=$(cat)
MODEL=$(echo "$input" | jq -r '.model.display_name')
echo "[$MODEL]"
```